The Claude reviewer, a part of the Discover phase in Anthropic's openshell-policy quickstart, has not run end to end, according to the architecture document. Its sessions are archived right after the verdict, and a failed archive is ignored. Those sessions have no budget, and the reviewer agent is not pinned to a version. The document adds that the Run phase, in which proposals are off and the dispatcher proves every sandbox, has no demo, and that admission's checks have not run against the API.